Leaving the permissions blank seemed simplest to the developer of a ski resort's guest-complaint agent, who expected the help-desk MCP server to work out what the agent needed.

On a `wag` credential, used for workload authorization grants in Claude Managed Agents (beta, available by request), the field in question is `scope`. It is optional, but omitting it leaves two possible outcomes: the authorization server applies its default scope, or it refuses the request. To ask for specific access, list the OAuth scopes in one string, separated by spaces when there are several:

```json
{
  "type": "wag",
  "mcp_server_url": "https://mcp.example.com/mcp",
  "scope": "tickets:read"
}
```

This is a request, not a guarantee, because the authorization server determines which scopes to grant. The MCP server's documentation says whether to set the field, and changing it later requires replacing the credential.